A procurement agent mixes several abilities: Claude searches for suppliers online, reads their pages, clicks through ordering portals and operates a desktop purchasing program. Sometimes only the conversation gets reprocessed; other times the system prompt does too. The developer wants to know which ability causes which.

Prompt caching on the Claude API stores a prefix in three levels, `tools` → `system` → `messages`, and different tools reach different levels:

| Tool | Trigger | Caches affected |
| --- | --- | --- |
| Web search | Enabled or disabled | System and messages |
| Web fetch | Enabled or disabled | System and messages |
| Computer use | Screenshot presence | Messages |
| Browser use | Screenshot presence | Messages |

A rewritten system prompt therefore points to a web tool being switched, while a messages-only loss fits images toggling between present and absent. Other changes matter as well: modifying tool definitions invalidates all three levels.